**Which route does the collector need to serve?**

Olga inherits a telemetry collector from a departed colleague and must work out where Claude Platform was told to send traces. The setup entry she finds has no address for traces at all.

That entry is `platform_telemetry_destination_created` in Anthropic's Compliance API activity feed (`GET /v1/compliance/activities`), logged when a telemetry destination is registered. A destination may have a separate traces URL. If so, `traces.endpoint_url` shows its scheme, host and port, for example `"https://collector.example.com"`, without a path, though older events can carry the whole URL as stored.

When the destination has no separate traces URL, the field is omitted, and traces go to the whole endpoint URL plus `/v1/traces`. That is Olga's case. "Whole" includes any path, which the activity's top-level `endpoint_url` drops in newer events, so she cannot always rebuild the exact address from the activity alone.